A GCC High or DoD tenant lives in the Azure Government cloud, which changes where the Entra application for the Claude for Government Microsoft 365 connector gets registered: at `https://entra.microsoft.us` (or `https://portal.azure.us`) instead of `entra.microsoft.com`. Standard GCC (Government Community Cloud) is different, since it uses the commercial Entra service and registers at `entra.microsoft.com`. On the Config page, the choice is recorded under **Azure cloud**: **Commercial** for GCC, **US Government GCC-High** or **US Government DoD** for the other two.